Before any bucket gets created or tested, and before a workspace uses it, someone reviews the Google Cloud organization policies. That is the order for Enterprise Frontier Safeguards (beta) customer-owned storage on Google Cloud Storage, where the policy check is the first of three parts. Being Project Owner isn't sufficient for editing those policies. The person making policy changes needs a role held on the Google Cloud organization itself, `roles/orgpolicy.policyAdmin`.